**Q: We deployed Claude Desktop through the Enterprise Admin Console, and I expected Anthropic's plugin marketplace to be there already. Is something broken?**

Nothing is broken. In an Enterprise Admin Console deployment, Claude Desktop doesn't add Anthropic's or Salesforce's plugin marketplaces on its own, so an administrator has to choose them. Go to **Organization settings > Desktop 3P**, open the **Plugins** page, and use the **Add** menu. The marketplaces are listed there under **Curated by Anthropic** or **From partners**. As with the other settings pages, you can save **Plugins** only after you have saved a connection on the **Connection** page.